Replay Theater, a Claude Code mod shared in anthropics/claude-code-playground, normally shows the last turn's edits in a pane. If the terminal can't place a pane, it draws the replay in the band above the prompt (`AbovePrompt`) instead. The authors have not tested this fallback, because the pane was placed at every width they tried, which were 80 and 120 columns.